# How to fix a Claude prompt in your own app code

Use these steps when your app on Claude Platform gets replies from Claude that need fixing before the app can use them. A reply like that points to a question your prompt left unanswered, and the steps find it.

1. **Imagine a newcomer.** Picture handing the prompt to a colleague who has never seen your app and has to do the task from the prompt alone. List what they would ask you first. If the prompt would confuse them, it will confuse Claude as well.

2. **Answer every question in the prompt.** Put each answer in the part where it belongs: context (the reply's purpose, destination, and reader), output format (how the reply looks), or constraints (what it must stick to or omit). Write the context as statements of fact and the other two parts as instructions. When Claude couldn't guess why an instruction exists, give the reason with it.

3. **Run several inputs.** Send the new prompt with several inputs from your app.

4. **Read the raw text.** View each reply as raw text, so that you see every character your app would send. Check for the faults you set out to remove, such as Markdown your app can't display, a blank that nobody fills in, or a detail your users shouldn't see.

5. **Repeat for leftover faults.** When a fault is still present, identify the question that remains open and answer that one too.

These steps have a limit. A few replies read by hand can't show how well the prompt performs across all of your app's inputs. Measuring that takes an eval, which is a test on your own cases that gives you a number to decide from. Claude Academy's Introduction to evals course is the next step.